**Capturing a server's tools at startup in Python**

When a robot-lawnmower dealer's support service boots, it should learn what the manufacturer's remote server can do, hold on to that, and log proof that later calls use the captured version.

Tool list pinning in the Claude API's MCP connector (beta) takes two Python SDK requests. The first leaves the `mcp_toolset` unpinned, so the API asks the Model Context Protocol (MCP) server and returns an `mcp_tool_listing` block. The second copies that block's entries into the toolset.

```python
import anthropic

client = anthropic.Anthropic()
mcp_servers = [{
    "type": "url",
    "url": "https://example-server.modelcontextprotocol.io/sse",
    "name": "example-mcp",
    "authorization_token": "YOUR_TOKEN",
}]
messages = [{"role": "user", "content": "What tools do you have available?"}]

first = client.beta.messages.create(
    model="claude-opus-5-6",
    max_tokens=1024,
    betas=["mcp-client-2026-09-15"],
    mcp_servers=mcp_servers,
    tools=[{"type": "mcp_toolset", "mcp_server_name": "example-mcp"}],
    messages=messages,
)
listing = next(block for block in first.content if block.type == "mcp_tool_listing")

second = client.beta.messages.create(
    model="claude-opus-5-6",
    max_tokens=1024,
    betas=["mcp-client-2026-09-15"],
    mcp_servers=mcp_servers,
    tools=[{
        "type": "mcp_toolset",
        "mcp_server_name": "example-mcp",
        "tools": [
            {"name": tool.name, "description": tool.description,
             "input_schema": tool.input_schema}
            for tool in listing.tools
        ],
    }],
    messages=messages,
)
print([block.type for block in second.content])
```

The printed types contain no `mcp_tool_listing`, because the API didn't ask the server the second time.